**Q: When does using two Claude models together actually beat using one? And what's this "advisor" setup I keep hearing about?**

Two models can beat one in exactly two measured shapes: advisor and orchestrator. Both are architecture changes to a Claude API application, so validate them as such.

In the advisor pattern, a cheaper model, the executor, runs the loop and consults a frontier model on hard decisions. It pays off under two conditions: the capability gap between the models is wide, and the executor really does consult. The orchestrator pattern works in the other direction, with a frontier model planning and delegating bulk work to cheaper workers. If either design routes one conversation between models, each switch cold-starts the prompt cache.